**Q: What has to be true about my tools for prompt caching to be useful on the Claude API?**

They need to be stable across requests. Prompt caching stores a prefix, the repeated opening portion of a request, so that later requests pay less for those tokens. When your tool definitions stay the same from call to call, you cache them once and reuse that cached prefix across thousands of requests.

The ideal case is a tool list that is large but fixed, for example a travel assistant that exposes the same set of booking functions to every user. One limit to keep in mind: caching cuts the cost of the definitions on subsequent requests, but they still take up just as many tokens in Claude's context window.